**Want to try out my Claude skill but have no input I can share. Options?**

Have Claude invent the input. A skill (written instructions that Claude opens when a job matches them) can be tested on your own material or on a made-up example, and the second route requires you to share nothing. Start a new chat, turn memory off for that chat before the first message if it is on, and send a prompt like this with your skill's name filled in:

```
Make up a realistic input for my [name of your skill] skill and show it to me. Then use the skill on it.
```

The prompt asks Claude to display the example first and then apply the skill to it.